# Migration note: dropping the STS call after a move to EKS

Our inference worker used to reach the Claude API through Workload Identity Federation (WIF) by requesting an identity token from AWS STS. Now that it runs in an EKS pod, it can use a Kubernetes-projected service-account token, an OIDC-compatible token that the Anthropic SDK reads from a file. The mechanism is the one used by WIF with Kubernetes, and it takes two fewer AWS configuration steps than the STS path.

**Limits and requirements.** The projected token works only inside a pod. The cluster needs an IAM OIDC provider enabled, and we need `kubectl` access to it.

**New issuer.** Every EKS cluster has its own OIDC issuer URL, which we register as the federation issuer.

```bash
aws eks describe-cluster \
  --name <cluster-name> \
  --query "cluster.identity.oidc.issuer" \
  --output text
```

The result resembles `https://oidc.eks.us-west-2.amazonaws.com/id/6FA42E7BFDE8549CB...`.

**New pod spec.** The pod names its service account, projects a token for the Anthropic audience with a 600-second expiration, and mounts it read-only.

```yaml
spec:
  serviceAccountName: inference-worker
  volumes:
    - name: anthropic-token
      projected:
        sources:
          - serviceAccountToken:
              audience: https://api.anthropic.com
              expirationSeconds: 600
              path: token
  containers:
    - name: app
      image: your-registry/inference-worker:latest
      env:
        - name: ANTHROPIC_IDENTITY_TOKEN_FILE
          value: /var/run/secrets/anthropic.com/token
        - name: ANTHROPIC_FEDERATION_RULE_ID
          value: fdrl_...
        - name: ANTHROPIC_ORGANIZATION_ID
          value: 00000000-0000-0000-0000-000000000000
        - name: ANTHROPIC_SERVICE_ACCOUNT_ID
          value: svac_...
        - name: ANTHROPIC_WORKSPACE_ID
          value: wrkspc_...
      volumeMounts:
        - name: anthropic-token
          mountPath: /var/run/secrets/anthropic.com
          readOnly: true
```

The value of `ANTHROPIC_IDENTITY_TOKEN_FILE` is the mount path followed by the projected file name, `token`. Of the five environment variables, `ANTHROPIC_WORKSPACE_ID` carries a condition: it is required when the federation rule covers multiple workspaces.